Maya, a contract developer, has inherited a company's calling integration that has stopped working, and she doesn't know where to look first. Before she opens a debugger, she can run the Zoom Phone 5-Minute Preflight Runbook. It is a checklist in the phone skill of the partner-built Zoom plugin, kept in Anthropic's knowledge-work-plugins GitHub repository at `partner-built/zoom-plugin/skills/phone/RUNBOOK.md`, and its instruction is "Use this before deep debugging."

The runbook has seven steps, in this order:

1. Product prerequisites
2. App and OAuth
3. Integration surface
4. Event/data correlation
5. Migration posture
6. Security controls
7. A fast decision tree

The first six steps are lists of conditions to confirm. The seventh matches four common symptoms to their likely causes. Maya works through them in order and starts deep debugging only after that.